**The meal-plan example of clear and direct prompting**

The meal-plan example in the Claude Academy course "Claude with Amazon Bedrock" puts the "being clear and direct" technique into practice on a prompt for Claude. It starts from a weak prompt that simply asks, "What should this person eat?" After the technique is applied, the line becomes: "Generate a one-day meal plan for an athlete that meets their dietary restrictions."